**When Node.js `fetch()` skips the agent's proxy**

In a Claude Code or Agent SDK deployment, requests from curl, pip, npm, and git may show up at the proxy while requests made with Node.js `fetch()` do not. The reason is that honoring `HTTP_PROXY`/`HTTPS_PROXY` is up to each program. Most tools follow the variables, some connect directly, and `fetch()` disregards them in its default configuration. To make it use the proxy variables on Node 24+, set `NODE_USE_ENV_PROXY=1`.